**Inline `tool_definition` for computer use: supported?**

Not during the `inline-tools-2026-09-15` beta. On the Claude API, that beta normally lets a `tool_addition` block carry a complete tool definition in the middle of a conversation, but the computer use and browser use tools are exceptions.

Declare those two in the request's `tools` array from the start, then add them by reference. A reference names an already declared tool instead of defining it. This Python message shows the shape, with a placeholder for the name you declared:

```python
{"role": "system", "content": [
    {"type": "tool_addition", "tool": {"type": "tool_reference", "name": "<declared tool name>"}},
]}
```

The message is appended to `messages[]` and requires a model that supports mid-conversation tool changes, such as Claude Opus 5.6.